**`--cloud`, `/teleport` and Remote Control with the HIPAA configuration**

`--cloud`, `/teleport`, and Remote Control are refused in Claude Code in the terminal when the HIPAA configuration is applied to a Claude Enterprise organization and cloud sessions and Remote Control are off. An Owner can turn those two features on once the unified HIPAA configuration is applied. Under the earlier HIPAA configuration, which covers Claude Code (local mode) and Cowork (local mode), cloud sessions and Remote Control aren't available.